**Letter case matters when naming tools in `only` and `except`**

A custom tool defined as `GetDocs` is not matched by the spelling `getdocs` when a Claude Managed Agents web_fetch filter lists the tools whose results may, or may not, contribute fetchable URLs. The match is exact, with no case folding. The field subject to this rule is `name` on each `tool_reference` object in a `url_sources` list of type `only` or `except`, and its length must fall between 1 and 128 characters. Such filters are sent through `POST /v1/agents`, a beta endpoint requiring the `managed-agents-2026-04-01` header value.

```json
{
  "type": "only",
  "tools": [{"type": "tool_reference", "name": "GetDocs"}]
}
```